A developer building an online yoga studio sees her own picture on the page, but students who turn on their cameras later never appear. According to the Zoom plugin's guide to the Zoom Video SDK for Web, the SDK is event-driven: an app listens for events in order to render participant videos. The guide also says that all SDK operations are async and should be called with `await`.

Her fix is a handler for `peer-video-state-change`, the event for changes in a participant's video. Here `client` is the SDK client and `stream` is the media stream obtained after joining.

```javascript
client.on('peer-video-state-change', async (payload) => {
  if (payload.action === 'Start') {
    const element = await stream.attachVideo(payload.userId, VideoQuality.Video_360P);
    container.appendChild(element);
  } else {
    await stream.detachVideo(payload.userId);
  }
});
```

The handler is declared `async` so that both stream calls can be awaited.